**When a self-hosted Managed Agents server can't reach its mail server**

Risk detection email depends on the self-hosted Claude Managed Agents server being able to reach the mail server directly. An operator troubleshooting the connection verifies two things: that `mail.host` and `mail.port` hold the right values, and that a direct path to them exists from the server. A restart follows any fix. The log messages that call for this review contain `lookup`, `connection refused`, or `i/o timeout`.